During setup, a controls technician is told that two of the plant's systems disagree about when the same event happened. He is sure the settings he gave are correct and says so.

The disagreement comes from the offset self-check in the `onboarding` skill of the Claude for Manufacturing plugin, which cross-checks a shared event for clock skew. When the check finds a skew and the user insists the config is right, the skill tells Claude to report the skew and not override. The reason is that a real clock drift is a finding worth surfacing to the plant's IT.

Sometimes no test is possible, because no shared event exists to test the offset against. The config is then recorded as declared but unverified and placed on the gaps list, the skill's list of missing items and the skills they affect.